`unrestricted` networking in a Claude Managed Agents (beta) cloud sandbox carries risk in both directions. Outbound, anything in the sandbox can leave it, including files, tool outputs, and any credentials or secrets the developer placed there. Inbound, webpages, API responses and other content the agent reads can contain instructions that change what it does next, which is known as prompt injection.